Every time Tomás restarts his notebook, his script sends the whole document collection to the embedding API again, and he pays and waits for vectors he already had yesterday.

`VectorDB.load_data(dataset)` in the Claude Cookbook's Contextual Retrieval guide (September 2024, Python) avoids the repeat by checking two places first:

```python
def load_data(self, dataset: list[dict[str, Any]]):
    if self.embeddings and self.metadata:
        print("Vector database is already loaded. Skipping data loading.")
        return
    if os.path.exists(self.db_path):
        print("Loading vector database from disk.")
        self.load_db()
        return
```

If embeddings and metadata are already in memory, the method returns without doing anything. If not, it looks for the pickle file at `./data/{name}/vector_db.pkl`, where `name` is the name given to the database, and loads it. Only when neither exists does it embed all chunks with Voyage AI and save the result to disk. Tomás therefore pays the embedding cost once, and later restarts read the saved file.